**`tool_to_text` output for `get_weather`**

`tool_to_text`, the Python function that converts a tool definition into text for embedding in the Claude Cookbook's "Tool search with embeddings" recipe, returns three lines for the `get_weather` tool. That tool is the first entry in `TOOL_LIBRARY`, the recipe's list of definitions, so the test call is:

```python
sample_text = tool_to_text(TOOL_LIBRARY[0])
```

The resulting text reads:

```
Tool: get_weather
Description: Get the current weather in a given location
Parameters: location (string): The city and state, e.g. San Francisco, CA, unit (string): The unit of temperature
```